On Friday evenings, a solar installer's back office starts an agent that recalculates panel layouts with sandbox scripts and a custom pricing tool, and then everyone goes home. The developer never built a stopping rule, because she counted on a stuck turn halting after 500 model replies.

That assumption fails on self-hosted Claude Managed Agents 0.20.0. The release removed the 500-reply stop for turns that call sandbox tools or custom tools, so a turn like this one can continue without a limit and keep spending through the weekend.

The control to use is a session budget, which sets an amount that the session may spend. Give one to every unattended session. The amount is written in cents: "500" is $5, so a $30 allowance for the weekend job is "3000".